**Briefing for a desktop support team: what Compliance API session capture does on a laptop**

Nothing has to be deployed to user devices for the Compliance API to capture local sessions in a Claude Enterprise organization. Anthropic records each conversation on the server side as the client's requests reach the Claude API. No software is installed, and no data is gathered beyond the requests the client already sends.

**Products covered.** Capture depends on the Compliance API being enabled and applies while users are signed in with their Claude Enterprise account in these products:

- Cowork in Claude Desktop
- Claude Code in the terminal, Claude Desktop, or an IDE extension
- The Claude Science desktop app (beta coverage)
- Claude for Microsoft 365 in Excel, PowerPoint, Word, and Outlook
- The add-ins for Google Docs, Google Sheets, and Google Slides (beta coverage)
- Claude in Chrome's classic side panel and scheduled shortcuts (beta coverage)

Their `product_surface` is `cowork`, `claude_code`, `claude_science`, `claude_in_chrome`, or a value starting with `office_agents`.

**What a transcript can answer.** It shows what Claude was asked to do and what Claude returned. It is not a log of the machine. File and network activity is visible only through tool calls and tool results, so a local file that the session never sent leaves no trace.

**Requests to route elsewhere.** Terminal type, workspace paths, and similar host and device metadata are returned by neither the local nor the remote (cloud) session endpoints. OpenTelemetry logging for Cowork and Claude Code does carry them. That option requires an admin to configure an OTLP endpoint and content-capture settings, and your organization runs the collector and storage that receive the pushed data. Compliance API sessions, by contrast, are Anthropic-hosted and pulled over HTTPS with the existing Compliance Access Key. Token usage and cost are also absent from session data; they come from the Claude Enterprise Analytics API or from OpenTelemetry logging.